Trying Claude's summarization on a PDF of one's own, while following the Claude Cookbook guide "Summarization with Claude" (August 7, 2024), takes two changes: import the file into the directory, then edit the Python variable `pdf_path` so that it names the new file. Left unchanged, that variable refers to the guide's demo document, a Sublease Agreement that is publicly available on the sec.gov website and stored as `data/Sample Sublease Agreement.pdf`.